**Q: Do I have to wrap a skill in a plugin before Claude can use it?**

No. In Claude, skills and connectors also exist outside plugins. A standalone skill that you add is available in every session, with or without a plugin.

A plugin is a way of bundling: it puts the skills and connectors for a role, such as Sales, Finance, Legal, or Marketing, into a single package. That package can be customized with your team's tools, standards, and reference material, then shared as a `.plugin` file. If all you have is one skill that you want on hand whenever you work in Claude, adding it as a standalone skill is enough.